**Q: Can a managed settings problem stop `CLAUDE_CODE_EVEN_MORE_DANGEROUSLY_SKIP_PERMISSIONS` from working in Claude Code? And who fixes it?**

Yes, it can. Until Claude Code has successfully read your managed settings sources, the variable has no effect, and critical-path `rm` and `rmdir` commands keep their usual prompt or denial in `bypassPermissions` mode.

The fix depends on the failure. Server-managed settings that keep failing to load are a troubleshooting case of their own, and so is a failed Windows registry query. For any other failure, ask whoever manages that settings source to fix it. The variable requires Claude Code v2.1.311 or later and removes a safety prompt for destructive deletes such as `rm -rf ~`, so set it only in an isolated environment you can afford to lose.